`bash_code_execution` and `text_editor_code_execution` are the two capabilities that Claude gains from the code execution tool in the Claude API. The first runs shell commands. The second creates, views and edits files. Access to both is automatic once this server-side tool appears in the `tools` array:

```json
{
  "type": "code_execution_20260120",
  "name": "code_execution"
}
```